`TUNNEL_ID` and `ANTHROPIC_WORKSPACE_ID` are the two conditional exports for a programmatic token rotation in a Docker Compose deployment of Claude Platform MCP tunnels (research preview). Set `TUNNEL_ID` only if you set it during install, and `ANTHROPIC_WORKSPACE_ID` if your Workload Identity Federation rule is workspace-scoped. The other three variables are needed before every such re-run of the setup component. Re-mint the identity token, because the one from install will have expired.

```bash
# export TUNNEL_ID=tnl_...
export ANTHROPIC_FEDERATION_RULE_ID=fdrl_...
export ANTHROPIC_ORGANIZATION_ID=00000000-0000-0000-0000-000000000000
# export ANTHROPIC_WORKSPACE_ID=wrkspc_...
export ANTHROPIC_IDENTITY_TOKEN=...
```